**Q: Can I run something right before Claude Code compacts the context, and again afterwards?**

Two hook events bracket that operation. `PreCompact` fires before context compaction, and `PostCompact` fires after context compaction completes. A hook is a handler you define (a shell command, HTTP endpoint, MCP tool call, LLM prompt, or subagent) that Claude Code executes automatically when the event fires.

Put work that has to happen ahead of compaction on `PreCompact`, and put work that depends on compaction having finished on `PostCompact`. To record both edges, for instance to log when a compaction began and when it completed, register a handler on each event.